Hired last week as IT administrator at a design studio, Ines inherits a list of links between Claude and Google Cloud. One entry is called just "agents", and she wonders who picked such a vague label.

Nobody picked it. Claude Tag derives the name of a Google Cloud connection from what was entered in the **Connect a Google Cloud identity** dialog. When the **Service account to act as (optional)** field holds a service account, the connection is named after that service account. When the field is empty, the name is the provider's ID, the last part of the workload identity provider's resource name.

For this provider, connected with no service account, the connection is named `agents`:

```text
//iam.googleapis.com/projects/123456789/locations/global/workloadIdentityPools/claude/providers/agents
```

Ines can therefore tell that her entry has Claude acting as the federated identity itself.